Reading a Claude Tag Bundle credential is the step to take before rotating its secret with the Claude Tag API (beta, Claude Enterprise organizations only). The credential lets Claude call an outside service from Slack, and its hosts and settings, including any token endpoint, will apply to the new secret. Another person might have altered them, so check them first. In Python:

```python
client = anthropic.Anthropic()

credential = client.beta.organization.claude_tag.bundles.credentials.retrieve(
    "apc_01SvpyRQK3nN6eH9uhRA7n1q",
    bundle_id="capp_011CZkZjLP1cWxj5EtMmdgbq",
)

print(credential.display_name)
```